**I put our product briefs in the prompt. Isn't that enough to keep Claude's answers limited to them?**

State the limit explicitly as well. External knowledge restriction is the technique of instructing Claude to use only information from the provided documents and not its general knowledge. It is one of the advanced ways to reduce hallucinations, the name for generated text that is factually incorrect or inconsistent with the given context. A restricted request might read:

```text
Draft a press release using only information from these product briefs. Do not use your general knowledge.
<documents>
{{DOCUMENTS}}
</documents>
```

`{{DOCUMENTS}}` is the placeholder for your briefs. You can pair the restriction with permission to say "I don't know," so that Claude has an allowed response when the briefs lack the needed information.